# The Compliance API Activity Feed: who sees what

The Activity Feed is the Compliance API's record of activities in an organization. Its contents depend on the key that reads it, and they grew in December 2026.

**Scope of the key.** Starting December 8, 2026, Compliance API keys restricted to one organization returned three more kinds of activity: sign-ins, sign-outs, and changes to the parent organization's security settings. Parent organizations received the change gradually, and keys for the parent organization saw no difference.

**Paging.** A page may contain fewer activities than `limit`, so its length says nothing about the end of the feed. In this Python sketch, `fetch_next_page` and `store` are the application's own helpers:

```python
while True:
    page = fetch_next_page()
    store(page)
    if not page["has_more"]:
        break
```

**File labels.** On December 9, 2026, the feed began showing Microsoft Purview sensitivity labels (MIP labels) on files that members upload to a chat or project. For files in chats, the file metadata and chat messages endpoints could return labels too. Labels were in beta for Claude Enterprise organizations.

**Connector decisions.** The feed records approvals, denials, and blocks that Enterprise Admin API keys make. The connectors and connector requests themselves became readable on December 9, 2026 through the Admin API's Connectors API, then in beta for Claude Enterprise organizations, using a Compliance Access Key with the `read:compliance_org_data` scope.

**A related release.** Security center went out of beta for Claude Enterprise organizations on that same date, while labels and the Connectors API remained in beta.